The Claude Security GitHub Action (`anthropics/claude-plugins-official/plugins/claude-security`) scans code for security vulnerabilities and has three outputs. `skipped` is `true` on a run that passes without a verdict, and it is also `true` on every run that was given the input `report`. The output `report` is for the second job, which takes it as an input and then drafts and posts only the suggested fixes. The output `receipt` is for the step named `Receipt`.